After inheriting a Claude API organization from a departed colleague, a systems administrator named Oskar finds two workload identity federation issuers on his cleanup list. One needs inspecting and changing, and the other should be retired.

The Claude API addresses a single federation issuer by its ID, shown in paths as `{federation_issuer_id}`. Three endpoints cover Oskar's list:

```
GET  /v1/organizations/federation_issuers/{federation_issuer_id}
POST /v1/organizations/federation_issuers/{federation_issuer_id}
POST /v1/organizations/federation_issuers/{federation_issuer_id}/archive
```

Get Federation Issuer is the first line. Update Federation Issuer is the second, sharing the path but switching the method to `POST`. Archive Federation Issuer is the third, also a `POST`, with `/archive` appended.

Oskar's Admin API key is no use for any of the three, because these endpoints don't accept such keys. They require an OAuth access token with the `org:admin` scope, from `ant auth login --scope org:admin` or a workload identity federation rule.